The Common Room plugin is a partner-built plugin that lives at `partner-built/common-room` in Anthropic's `knowledge-work-plugins` repository on GitHub. It supplies go-to-market (GTM) workflows powered by Common Room. Those workflows are account research, contact research, call prep and follow-up, personalized outreach, prospecting, account and champion watchlists, contact actions, manager reporting, ROI attribution and weekly briefings.